Data retention, a Claude Console page at https://platform.claude.com/data-controls/retention, reports on customer-owned buckets for Enterprise Frontier Safeguards (beta). Select **Organization** at the top, and each bucket's status is listed under **Storage destinations**. The status has a limit as a health signal: when Anthropic's daily check of a bucket is inconclusive, the status stays the same, so a bucket that has stopped working can go unnoticed there.